An overnight job that Ingrid built on Claude Code sometimes runs much longer than planned. In her gateway's logs she finds the pattern: a request falls back to being sent without streaming, times out, and is sent again. She would like a ceiling on those repeats rather than killing the job with an outside timer.

Claude Code has an environment variable for that case. Version 2.1.285 of September 29, 2026 added `CLAUDE_CODE_NONSTREAMING_TIMEOUT_RETRIES`, which caps how often a non-streaming fallback request is re-sent after it timed out. Its scope is that specific situation: a fallback request, sent without streaming, that hit its timeout.

Ingrid sets the variable in the environment that her job launches Claude Code from. She also runs `claude --version` on the job's machine to check that the installed version includes it.